Some tests of Anthropic's official C# SDK alter state outside themselves, and the `anthropic-sdk-csharp` contributor guide requires them to put back what they changed. It also assigns them to collections. To stop tests that redirect `Console.Error` from interleaving with one another, they all share `[Collection("console stderr")]`. A test that modifies environment variables goes into a collection whose definition turns parallelization off, and it joins by way of `[Collection("EnvVarMutating")]`.